**Q: Graphite's Claude-powered reviewer: how much faster is PR feedback?**

It is 40x faster, according to Anthropic's case study on Graphite, the developer platform. The pull request (PR) feedback loop dropped from 1 hour to 90 seconds with Graphite's AI code reviewer, which runs on Claude. A pull request is a proposed code change waiting for review, so the figure concerns how long a developer waits for feedback on it. On scale, the case study also reported that Graphite supported hundreds of thousands of pull requests across its customer base.